**One call needs different auto-resume behavior**

A Python client built with `Anthropic(middleware=[BetaAutoResumeMiddleware(max_resumes=3)])` resumes early-stopped turns up to three times. A particular call may need a higher or lower limit, or no resuming at all.

For different limits, create a second `BetaAutoResumeMiddleware` and attach it with `client.with_middleware()`. When a client has several, the Anthropic Python SDK follows the most recently added one. For no automatic resuming on that call, include `resumption={"type": "disabled"}` among the call's arguments.